**We need more quota for Claude on Agent Platform. Do I open a ticket with Anthropic?**

Go to Google Cloud for this one. Rate limits and quotas for Claude Models on Google Cloud (Google managed) are handled by Google Cloud, and its "Quotas for Anthropic Claude models" page covers the details, including how to ask for an increase.

Billing follows the same path: your invoice comes from Google Cloud, and the rates appear on its Generative AI pricing page. The endpoint type you call (global, multi-region, or regional) also affects what you pay. On Claude 4.5 and later models, multi-region and regional endpoints cost 10 percent more than global endpoints.